Working with probabilistic forecasts in Claude is the subject of nine tools from one marketplace listing. Three have short names: `get_forecast`, `list_forecasts` and `inspect_forecast`. Four more begin with `get_`, namely `get_forecast_structure`, `get_forecast_history`, `get_forecast_cdf` and `get_question_forecasts`. The last two refer to changes in a forecast: `compare_forecast_changes` and `explain_forecast_change`. All nine come from Mantic, listed in the Claude marketplace with the tagline "Explore judgemental forecasts".